**Comparing look-alike attributes in `anthropic_beta_bedrock_memory_stores`**

In the Anthropic Terraform provider, which is in public beta, the data source `anthropic_beta_bedrock_memory_stores` lists memory stores in its read-only `items` attribute. Several fields are easy to confuse with one another.

**Three ways to refer to a store**

| Attribute | What it holds | Point to remember |
|---|---|---|
| `id` | The store's unique ID, in the form `memstore_...` | Use it to attach the store to a session. |
| `name` | The store's human-readable name | It is a String, like the other two. |
| `resource_arn` | The ARN of the memory store itself | It is not the ARN of an IAM role, and it never changes. |

Attaching a store to a session calls for `id`. A configuration that reads `resource_arn` should allow for a missing value, since that attribute is null for a store that was created without an ARN.

**Two things named `created_by_me`**

The same name appears as an argument and as an item attribute, and both are Booleans. The argument is optional and works as a filter: it defaults to false, and when it is true the data source returns only memory stores that the caller created. The attribute is read-only and reports on a single store: its value is true when the caller making the list request is the one that created the store, and false in every other case.